Analytics chat in Claude Enterprise answers ad-hoc questions about usage and spend in plain language. An example is "who spent the most this month, and on which model?" It is one of three surfaces for reading spend, alongside the analytics dashboard and the Analytics API, and it fits a one-off question that doesn't need a report.